**Q: I implemented MCP header validation straight from SEP-2243 and return `-32001` on a mismatch. A colleague says that's out of date. Is it?**

Your colleague is right. SEP-2243 (created 2026-02-04), the Model Context Protocol proposal that mirrors JSON-RPC body fields into HTTP headers on the Streamable HTTP transport, originally assigned `-32001` to `HeaderMismatch`, the error used when headers and body disagree. After the SEP became Final, the error-code allocation update in PR #2907 reassigned `HeaderMismatch` to `-32020`. When you implement against the current MCP specification, read every `-32001` in the SEP as `-32020` and return the new code.

```
SEP-2243 as accepted:    HeaderMismatch = -32001
Current specification:   HeaderMismatch = -32020
```